# Troubleshooting: 404 or 400 from List Connector Request Blocks

**Symptom.** A call to `GET /v1/organizations/connector_request_blocks` on the Claude API fails with `404` or `400`. This endpoint lists Connector Request Blocks, each of which stops an organization's members from asking for one directory connector in claude.ai.

**Check the beta header first.** All requests need `anthropic-beta: ce-connectors-2026-09-16`. Without it the API answers `404` exactly as if the endpoint did not exist, so a correct path can look like a wrong one.

**Check whether the organization can use the API at all.** The Connectors API is a beta for Claude Enterprise organizations only. It is unavailable to Claude Platform (Claude Console) organizations and to organizations that have HIPAA readiness enabled.

**Check `organization_id` against the key.** A `read:compliance_org_data` or `read:org_audit` key created for all of a parent organization's linked organizations can use this query parameter to read a child organization instead of the organization the key was created in. The failures to look for are these:

| What was sent | Result |
|---|---|
| A value that is neither a UUID nor an `org_`-prefixed ID | 400 |
| An organization that is not a child of the key's parent | 404 |
| An organization where the Connectors API is not available | 404 |
| Another organization's ID, from any other kind of key | 404 |

The last row matters for keys that were not created parent-wide with one of those two scopes: they may pass only their own organization's ID.

**Check for a missing parameter.** If the key has no organization of its own, `organization_id` must be present on every request.